# Worked Example: Forecasting Customers from Leads

The method here comes from the performance-report skill in Anthropic's marketing plugin (GitHub repository anthropics/knowledge-work-plugins). The figures are hypothetical.

A team has ten months of lead counts. Ten points meets the lower end of the skill's minimum of 8-12 data points for a meaningful trend. Following the seven-step process, the team charts the metric, identifies its direction, calculates the rate of change, overlays key events, compares to benchmarks or targets, looks for correlations with other metrics, and forms causal hypotheses to test.

The skill offers five simple forecasting approaches:

- **Linear projection** extends the current trend line and is useful for stable metrics.
- **Moving average** averages the last 3-6 periods to smooth noise. Recent months of 900, 1,100 and 1,000 leads average 1,000.
- **Year-over-year comparison** takes last year's pattern as a baseline, adjusted for growth rate. Ten months of history does not cover a full year.
- **Funnel math** forecasts outputs from inputs. With 1,000 leads at a 2% conversion rate, the result is 20 customers.
- **Scenario modeling** builds best, expected and worst cases. At 2%, inputs of 1,100, 1,000 and 900 leads give 22, 20 and 18 customers.

The skill's caveats then shape the write-up. Forecasts are always ranges, so the team reports 18 to 22 customers. Ten points is fewer than 12, so the forecast is flagged as low confidence. The team projects only next month, since forecasts of 1-3 months are more reliable than long-term ones. It also notes that market shifts, competitive moves or economic changes can invalidate a trend-based forecast.